`thinking: {"type": "between_tools"}` is how Claude Sonnet 5.5 turns thinking off on the Claude API, at `high` effort or lower. With it, the model does not think before responding. It still writes short notes between tool calls, known as progress updates, and these are delivered as `thinking` blocks containing summary text. An application should return those blocks unchanged, together with the rest of the turn.